Two folders in the same sample plugin puzzled Tomás, a freelance web developer. He had found what looked like the same slash command written twice, once as a single file and once inside its own directory, and he wondered whether the two versions behaved differently.

They do not. The example-command skill in Anthropic's anthropics/claude-plugins-official repository states that a user-invoked slash command written as `skills/<name>/SKILL.md` is functionally identical to the legacy `commands/example-command.md` format. Both are loaded the same way, and only the file layout differs:

```
skills/example-command/SKILL.md   # skill layout
commands/example-command.md       # legacy layout
```

The example-plugin's README says it keeps the `commands/` file as a reference for the legacy layout and advises preferring the `skills/` directory format for new plugins. For the new Claude Code plugin Tomás is starting, that means a `SKILL.md` in its own directory under `skills/`.